SSH, Git LFS, tag pushes and branch deletion are unavailable to agents in self-hosted Claude Managed Agents. Repositories are attached by their HTTPS URL through a `github_repository` resource, and agents can push to the branches allowed in `git.allowed_push_refs`, but the four features named here stay off limits. Compare your repositories with the server's Git settings and limits to see whether they depend on any of them.